A backend team hosts its code on GitLab. Their reviewer, Santiago, has Claude Code examine each change, then copies the findings from his terminal into the merge request by hand, because asking Claude Code to post them once produced a message that the target was unsupported.

The copying is no longer needed. Claude Code 2.1.257 (September 1, 2026) improved the `/code-review` command so that its `--comment` flag posts findings on GitLab merge requests instead of reporting the target as unsupported:

```
/code-review --comment
```

The posting happens via `glab mr note`, the GitLab command-line call that adds a note to a merge request. If Santiago still sees the unsupported message, he can run `claude --version` to check whether his installation is older than 2.1.257.